**Tools and system survive, later messages do not**

Of the three prompt cache tiers on the Claude API (tools, system and messages), the first two can remain whole while the third changes from a point in the middle of the history. One event with this signature is the API leaving a thinking block out of the request, for instance after a `drop_block` from the history-editing check, or because the receiving model is unable to read the replayed block. The change to the messages cache begins where that block sat and runs onward. Such a block is called a dropped thinking block.